It is Monday morning, and Marcus, a QA tester, wants the most frequent open bugs of the past two weeks across every product his company ships. According to the `sentry-api` skill reference in Anthropic's claude-tag-plugins repository, Sentry issues have two search entry points with the same query grammar: `GET /api/0/organizations/{org}/issues/` for the whole organization and `GET /api/0/projects/{org}/{project}/issues/` for one project. Marcus uses the first:

```
GET /api/0/organizations/acme/issues/?query=is:unresolved&sort=freq&statsPeriod=14d&limit=100
```

`sort` accepts `date`, `new`, `freq`, `user`, `trends`, `inbox` or `recommended`. `statsPeriod` takes values such as `24h` or `14d`, and ISO-8601 `start` and `end` are the alternative. `project` (numeric ID or slug) and `environment` are both repeatable. `limit` is at most 100, and there is also a `cursor` parameter. Adding `shortIdLookup=1` allows bare short IDs in `query`.